**Would an advisor model improve my one-question, one-answer bot?**

*Users ask a single thing, Claude replies, done. Some screens also let them pick the model themselves.*

Probably not much, since both cases are weak fits. Claude Platform's advisor tool (beta, header `advisor-tool-2026-03-01`) lets a cheaper executor model get strategic guidance from a higher-intelligence advisor model, and single-turn Q&A gives the advisor nothing to plan. A pure pass-through model picker is a weaker fit too, because your users already choose their own tradeoff between cost and quality. The third weak case is a workload where every turn genuinely requires the advisor model's full capability. The tool suits long agentic tasks where most turns are mechanical and the plan is what matters.